Suppose a Claude API request involved a session, file, message batch or skill, and you want to locate it in the Claude Console. The route is to select the request's workspace in the workspace picker on a page such as Files. The response supplies the workspace as an ID in its `anthropic-workspace-id` header, so you need the corresponding name before selecting it. That name is listed on the Console's Workspaces page.